Delta shedding is what the Claude Managed Agents (beta) server might do under load: it stops sending `event_delta` events, the incremental text previews, for a given event. The effect on the client is predictable. Whatever text has arrived forms a contiguous prefix of the full text, and no further deltas come for that event. The preview is cut short at the end, and the buffered `agent.message` still arrives complete.